**Q: How does canva-creator estimate Canva API usage for a campaign?**

The canva-creator skill in Anthropic's small-business plugin works out a generation budget and shows it to the owner before Stage 1, the posting calendar, begins. The default is 3 candidate designs for each calendar row bound for Canva, and each design costs about 5 API calls for autofill, export and polling. The skill gives Canva's limit as 100 requests per minute. Its sample budget for eight social rows looks like this:

```
Generation budget for this campaign:
  Canva (social) rows: 8
  Candidates per row:  3   (default — say "single candidate" to use 1)
  Total designs:       24
  API calls (approx):  ~120  (autofill + export + polling)
```

For that sample, the skill puts generation time at about 2 to 3 minutes.